**Live-listing check for Continue with Claude**

**Continue with Claude** is the button in the dialog box that Claude offers people who add your connector (sign-up from your connector, in beta). Once Anthropic has switched the box on, try it from your listing. Pick a Free, Pro, Max, or Ultra account that doesn't have the connector and has no account in your product, and use a browser logged out of your product. Add the connector, click the button, and finish connecting. The pages should match those on the connector's claude.ai test page. For another new-user run, remove the connector from Claude, delete the test account in your product, and log out.